**Briefing: the Solidity Workbench plugin**

Solidity Workbench is a plugin listed in the Claude marketplace at claude.com/marketplace/plugins/solidity-workbench. Its listing summarizes it as "Solidity skills for coding agents," and the page carries an "Add to Claude" link.

**Stated purpose.** The listing describes one capability, called Solidity Storage Optimizer, which is aimed at the cost of contract storage. In the listing's words, it "reduces what a contract pays for storage: fewer slots per record, and freed slots reused." A slot here is a 256-bit unit of a contract's storage. The claim therefore has two parts: each record occupies fewer slots, and slots that have been freed are put to use again.

**Included skill.** Under "What's included," the listing shows a skill named `storage-optimizer`. According to its description, the skill lowers the storage that a Solidity contract pays for, and its techniques include these two:

- It packs the fields of a struct, a type that groups several fields, into fewer 256-bit slots.
- It quantizes `uint256` values with `uint-quantization-lib`.

The second technique has a condition attached. The listing says that quantizing applies "where exact packing is not enough," so it is presented as the answer to cases that packing alone does not resolve. These descriptions of the plugin's effect on storage are the marketplace listing's own claims.